# Stage crew waiting on a green light

A theater's lighting-cue assistant runs on self-hosted Claude Managed Agents, and the upgrade commands have just finished. The crew wants to send requests again, and the operator needs a better signal than clean terminal output.

The check is the same on Kubernetes and Docker Compose: start a new session and ask the agent to run a command.

- **The command runs.** Clients can send messages again. Finish any changes that had to wait for the upgrade, such as replacing exposed secrets.
- **The release doesn't start, or the command doesn't run.** Troubleshoot the upgrade first. Roll back only if the cause can't be fixed.

Rolling back can be costly. The upgrade's database migration can't be undone, so a rollback might mean restoring a backup, which loses everything written after that backup was made.